**Scoping a customer-managed key to one Workspace's encryption compartment**

A Claude API Workspace has an encryption compartment, and a customer-managed encryption key (CMEK) is scoped to it in different ways by cloud. With GCP or Azure, the compartment identifier can stay out of the key configuration, since Anthropic handles the binding automatically. With AWS KMS, when the key isn't bound to a user profile, the identifier belongs in the condition of the KMS key policy. It is returned in the Workspace object, including the Create Workspace response, as `compartment_id`.